**`items.initial_events.user_define_outcome`**

`user_define_outcome` is one of the nested attributes of `items.initial_events`, the list of events sent to each session immediately after creation, in the Anthropic Terraform provider's `anthropic_beta_deployments` data source. It exposes three attributes, and all three are read-only. `description` is a String, `max_iterations` is a Number, and `rubric` is a nested object of type Attributes.

```text
items.initial_events.user_define_outcome.description     (String)
items.initial_events.user_define_outcome.max_iterations  (Number)
items.initial_events.user_define_outcome.rubric          (Attributes)
```